# A Manual Test Session for a New Slash Command, in Order

This sequence comes from testing-strategies.md, the testing reference in the command-development skill of the plugin-dev plugin in Anthropic's claude-plugins-official repository. It covers Level 3, manual command invocation, and extends into the argument cases of Level 4. Level 3 has three goals for a Claude Code slash command: it shows up in `/help`, it runs without errors, and its output matches expectations.

**First, start Claude Code in debug mode.**

```bash
claude --debug
```

**Second, open the help list** with `/help` and look for the command among the entries.

**Third, call it with no arguments**, as `/my-command`, and check for a reasonable error or reasonable behavior.

**Fourth, call it with valid arguments**, as `/my-command arg1 arg2`, and verify the expected behavior.

**Fifth, follow the debug log** for errors or warnings.

```bash
tail -f ~/.claude/debug-logs/latest
```

With the session open, a tester can continue through the guide's six-case argument matrix, written here for a command named `/cmd`. `$1` and `$2` are the placeholders for the first and second positional arguments.

1. `/cmd` alone should be handled gracefully or return a useful message.
2. `/cmd arg1` should substitute `$1` correctly.
3. `/cmd arg1 arg2` should substitute both `$1` and `$2`.
4. `/cmd a b c d` should either capture all of the arguments or ignore the extras appropriately.
5. `/cmd "arg with spaces"` should handle the quotes correctly.
6. `/cmd ""` should handle the empty string.